Owen's team lead asked him whether adding context to code snippets improves search results. He realizes he has nothing to compare against, since he never measured plain search on the same data.

The Claude Cookbook's Contextual Retrieval guide (September 2024) begins with such a baseline. It loads a pre-chunked dataset of 9 codebases and indexes it with `VectorDB`, the guide's own in-memory Python class that embeds chunks with Voyage AI:

```python
with open("data/codebase_chunks.json") as f:
    transformed_dataset = json.load(f)

base_db = VectorDB("base_db")
base_db.load_data(transformed_dataset)
```

`json.load` reads the chunk file, `VectorDB("base_db")` creates the named database, and `load_data` embeds and saves the chunks. The run processes 737 chunks and ends with the message "Vector database loaded and saved. Total chunks processed: 737". Owen can check his count against that number, then use `base_db` as the reference point for later retrieval improvements.